**Q: I assume Anthropic only deployed its incident response agent because the security team judged it to have no risk. Is that right?**

No. Deputy CISO Jason Clinton writes in "Zero risk isn't the job: a CISO's guide to agentic AI" that the agent "wasn't risk-free." Anthropic accepted it because it operated on a bounded write surface with full audit coverage, a risk profile the team was comfortable with. When the team assessed blast radius, or how much damage a misaligned agent could do, the worst outcome it could construct was some mildly sensitive log lines posted into an incident channel that was already locked down. Observability was also strong: every action landed in Anthropic's SIEM, the system where security events are collected and investigated, so anything unexpected would surface in minutes, not weeks.